A release manager worries that pull requests to a large Claude plugin marketplace will crawl if CI has to fetch every listed plugin whenever someone changes one line.

The `validate-plugins` action in anthropics/claude-plugins-community avoids that by splitting its work. Steps 11 (policy invariants) and 20 (the CLI's schema check) always run on the full marketplace file. Steps 30, 40 and 41 are diff-gated for fast PR CI, meaning they look only at what changed: step 30 at changed external entries, and steps 40 and 41 at changed folders.

Two inputs switch the per-plugin steps off entirely. `skip-external` disables step 30, and `skip-local-folders` disables steps 40 and 41. Both default to `false`. For example, a job that should leave in-repo folders alone sets:

```yaml
        with:
          skip-local-folders: "true"
```